Script order matters when the Zoom CoBrowse SDK is loaded on a plain HTML page, so the official snippet should be followed exactly. Patterns such as ESM imports and `import.meta` are treated as bundler-only and should stay out of plain HTML unless a bundler is added. The trouble arises because the quickstarts presume Vite or a modern build pipeline. The cobrowse-sdk troubleshooting guide in the Zoom plugin for Claude files this under "Plain HTML / Express Integration Friction".